**A custom evaluation system for Agent Skills**

A custom evaluation system is something developers can create to run tests of an Agent Skill, the `SKILL.md`-based instructions that Claude loads when they are relevant. It fills a gap, because there is currently no built-in way to run Skill evaluations. The results matter: evaluations are the source of truth for measuring how effective a Skill is.